The wall display in a coworking company's office has room for ten lines of Claude usage. Its developer asked for ten, yet the list runs far off the bottom of the screen.

In the Usage and Cost Analytics API (in beta), `limit` sets only the page size. The Python SDK fetches the remaining pages as the results are read, and so does the `ant` CLI, so `limit=10` does not cap the result at 10 rows. To show ten lines, the code stops reading after ten:

```python
client = anthropic.Anthropic()

rows = client.beta.organization.analytics.usage.list(
    starting_at="2026-09-01T00:00:00Z",
    ending_at="2026-09-08T00:00:00Z",
    time_bucket_width="1d",
    group_by=["model"],
    limit=10,
)

for i, row in enumerate(rows):
    if i == 10:
        break
    print(row.group.model, row.usage.total_tokens)
```

Rows arrive with the largest `total_tokens` first, so these are the ten biggest model-and-day combinations.